**Does the Product Counsel plugin in claude-for-legal come with eDiscovery and case management built in?**

No, neither is bundled. The Product Counsel plugin (`product-legal`) in Anthropic's `anthropics/claude-for-legal` GitHub repository has some features that reference external integrations, and these fall into five kinds: document management, launch trackers, eDiscovery, case management and regulatory feeds. Installing the plugin does not supply these integrations. A feature that mentions one of them is pointing to something that lives in your own environment, separate from the plugin. To find out which ones your environment offers, run `/product-legal:cold-start-interview --check-integrations`.